**The script memory limit**

The memory limit for async tools in Claude Managed Agents (beta) covers all the open scripts of a thread together. Each script, its data and its open calls count toward it. The limit can be lower while other threads or sessions use a lot of memory. Once it is passed, the server ends one or more of the scripts and closes their open calls, and the agent gets an error. A script that ends might not be the one that passed the limit.